More Code Reviews than the Code Review settings ask for, and charges during a trial in observe mode, are both expected results of one Claude Approvals starter policy. Each push to a GitHub pull request can trigger a billed Code Review under "Let Claude approve when Code Review passes", on top of a lower number set elsewhere in those settings. Keeping `mode: observe` in `.claude/approvals.yml` does not avoid the billing.